The `CLAUDE.md` of anthropic-sdk-typescript, a repository mostly generated from the OpenAPI spec, prefers generated types to hand-written copies. It also prefers code that passes through what it doesn't handle, so that the code needs no complete list of generated fields, variants or names. A hand-written list needs a tripwire test, which compares the list with the generated type it came from, only where a missed member would cause a bug, such as a new field dropped quietly.